An interior-design app shows its agent's progress in a live feed with a reply box underneath. The developer opened the feed on one thread inside the session, and now cannot find a way to post the client's reply to that thread.

Claude Managed Agents (beta) gives the two levels different abilities. A session's events can be listed, sent and streamed. A session thread's events can only be listed and streamed; they have no `send`. In Python and TypeScript:

```python
client.beta.sessions.events.list(...)
client.beta.sessions.events.send(...)
client.beta.sessions.events.stream(...)

client.beta.sessions.threads.events.list(...)
client.beta.sessions.threads.events.stream(...)
```

The feed can keep reading from the thread, while the reply box is wired to `sessions.events.send`, the one sending method of the five. A Go backend streams with `Sessions.Events.StreamEvents` and `Sessions.Threads.Events.StreamEvents` under `client.Beta`, and sends with `Sessions.Events.Send`.